Hosted on Anthropic gives a Microsoft Foundry deployment access to the full set of Claude models that Microsoft Foundry offers. It is intended for two kinds of workload: one that depends on a model hosted only on Anthropic, and one that depends on a feature available only when hosted on Anthropic. Global Standard is the single deployment type under this hosting option, which rules out creating a US Data Zone Standard deployment with it.